# Worked example: which model and organization does a chat belong to?

Suppose an administrator wants to know the model selected for a chat called "Product Requirements Discussion" and the organization it belongs to. The Claude Compliance API's List chats endpoint, `GET /v1/compliance/apps/chats`, reports both.

The request sends `anthropic-version` and authenticates through the `Authorization` header, with the compliance API key as a Bearer token. The endpoint also lists an `x-api-key` header, which is optional.

```bash
curl https://api.anthropic.com/v1/compliance/apps/chats \
    -H 'anthropic-version: 2026-10-21' \
    -H "Authorization: Bearer $ANTHROPIC_COMPLIANCE_API_KEY"
```

The matching entry in the `data` array of the 200 response includes these fields, with the others trimmed:

```json
{
  "id": "claude_chat_abc123",
  "name": "Product Requirements Discussion",
  "organization_id": "org_abc123",
  "organization_uuid": "abcdef01-2345-6789-abcd-ef0123456789",
  "model": "claude-opus-5"
}
```

The first answer is in `model`: the chat has `claude-opus-5` selected. A script that tallies chats by model needs a bucket for missing values too, because `model` may be null on legacy chats for which no model was ever recorded.

For the second answer, two fields appear to compete. The one to read is `organization_uuid`, which gives the UUID of the chat's organization, here `abcdef01-2345-6789-abcd-ef0123456789`. Its neighbor `organization_id`, showing `org_abc123`, also identifies the organization but is deprecated.